Curators at a regional museum paste donors' letters into a PHP cataloguing tool. The fields to capture are assembled in code at runtime, so no PHP class describes them, yet Claude's answer has to match them.

Structured outputs on the Claude API makes the response follow a JSON schema, and it accepts plain JSON schemas built at runtime. In the Claude PHP SDK, the schema is a normal associative array handed to `JSONOutputFormat::with()`, which sits inside `OutputConfig::with()`. Both classes live in the `Anthropic\Messages` namespace.

```php
use Anthropic\Messages\OutputConfig;
use Anthropic\Messages\JSONOutputFormat;

$message = $client->messages->create(
    maxTokens: 1024,
    messages: [['role' => 'user', 'content' => 'Extract: Ana Ruiz offers a brass sextant.']],
    model: 'claude-opus-5-6',
    outputConfig: OutputConfig::with(format: JSONOutputFormat::with(schema: [
        'type' => 'object',
        'properties' => [
            'donor' => ['type' => 'string'],
            'item' => ['type' => 'string'],
        ],
        'required' => ['donor', 'item'],
        'additionalProperties' => false,
    ])),
);
```

The runtime code must set `'additionalProperties' => false` on each object it creates and avoid unsupported schema features, which return a 400 error.